Comparing each bound in a proof with what the following line actually uses reveals a specific flaw. When the proven bound is parametrically stronger than what that next line consumes, the remedy is to weaken the bound until it is tight. The math-olympiad skill, a competition math plugin in Anthropic's claude-plugins-official repository, asks its presentation agent to fix this flaw in proofs that have already passed verification. Its reference file `presentation_prompts.md` files the problem under the heading overkill constructions.